**Q: I've registered our own Entra application to restrict who can use the Claude for M365 Bedrock role. What comes next?**

Three steps follow registration in a Bedrock direct deployment:

1. In AWS, add your application ID to the IAM OIDC identity provider's client ID list and to the role's trust policy, beside Anthropic's ID.
2. In Enterprise applications, open your application, add everyone who should have the role under Users and groups, then set "Assignment required?" to Yes under Properties.
3. Regenerate every add-in manifest that uses Bedrock, including Outlook's, by running `/claude-for-msft-365-install:setup` with `graph_client_id` set to your application ID. Raise the number in each `<Version>` element and redeploy.

The role is still not limited at that point. After the new manifests reach users, remove Anthropic's application ID from the client ID list and trust policy.